The "Universal Recipe" in the Zoom plugin's Windows Meeting SDK guide, part of anthropics/knowledge-work-plugins, is a six-step procedure for implementing any SDK feature. A developer finds the header file, identifies the interfaces in it, and implements the event listener. The remaining steps are to get the controller, register the listener and use the controller's methods, and finally test incrementally. In this SDK a controller offers a feature's actions and queries, and a listener receives its callbacks.